**I'm new to Claude Managed Agents. Is there a way to turn on fast mode for my agent, and where does that setting go?**

Fast mode is set with the `speed` field inside the agent's `model` object, and it applies on a model that has fast mode. An agent is the stored configuration you create before starting sessions. Its `model` field can be a bare model ID string or an object, and `speed` belongs in the object form:

```json
{
  "name": "Quick assistant",
  "model": {"id": "claude-opus-5-5", "speed": "fast"}
}
```

Here the agent uses `claude-opus-5-5` with `speed` set to `"fast"`. The same `model` object is where an agent's `effort` level goes, so if your configuration currently has only a string for `model`, convert it to an object first.